# Decision guide: validating a plugin marketplace through the Plugins API

**Can my organization use this at all?**
The Plugins API is limited to Claude Enterprise organizations. A Claude Platform (Claude Console) organization has no access, and an organization with HIPAA readiness enabled has none either.

**Which validation endpoint fits my marketplace?**

| Where the marketplace is | Endpoint |
|---|---|
| A public GitHub repository | Validate Plugin Marketplace Repository (`POST /v1/organizations/plugin_marketplaces/validate_repository`) |
| A `.zip` of the marketplace directory | Validate Plugin Marketplace Archive |

The repository endpoint answers whether the marketplace would synchronize into claude.ai. Calling it does not connect the marketplace and does not store it.

**Which key should call the repository endpoint?**

| Admin API key scope | Accepted? |
|---|---|
| `read:plugins` | Yes |
| `write:plugins` | Yes |
| `read:org_audit` | No |
| `read:compliance_org_data` | No |

One of the two plugin scopes is sufficient, so a key with only `read:plugins` can run the check.

**Can I gain throughput by splitting work between the two endpoints?**
No. The limit is 10 requests per minute per organization, and the repository and archive endpoints draw on it together. Six repository checks and four archive checks in the same minute use the full allowance.

**Does validation affect my other Plugins API traffic?**
Yes. Although validation is a `POST`, every validation request is also counted against the 300 requests per minute that Plugins API `GET` requests share.